**Q: Could someone show a complete Python example of a Claude Managed Agents coordinator that can use only the agents I list?**

The coordinator is the agent that delegates, and its `multiagent` block names who it may use. Disable `inline_agents` (agents it defines itself) under both `subagents` and `workflows`. Here `reviewer` and `test_writer` are existing agents:

```python
orchestrator = client.beta.agents.create(
    name="Engineering lead",
    model="claude-opus-5-6",
    system="Delegate code review to the reviewer and test writing to the test agent. For a change across many files, start a workflow run that reviews them in parallel.",
    tools=[{"type": "agent_toolset_20260401"}],
    multiagent={
        "type": "multiagent_20261001",
        "subagents": {
            "type": "enabled",
            "predefined_agents": [
                reviewer.id,
                {"type": "agent", "id": test_writer.id, "version": 4},
                {"type": "self"},
            ],
            "inline_agents": {"type": "disabled"},
        },
        "workflows": {"type": "enabled", "predefined_agents": [reviewer.id],
                      "inline_agents": {"type": "disabled"}},
    },
)
```

The coordinator can delegate to the reviewer, version 4 of the test writer, or copies of itself. Workflow runs use the reviewer. This beta type is not accepted on Amazon Bedrock, which takes only `coordinator`.